**Does the toolset string change when a new Claude model is released?**

When newer models ship, the tool configuration of a Claude Managed Agents (beta) agent can keep its built-in toolset type exactly as written. The numeric suffix might make the string resemble a model alias, but it refers to something else: `agent_toolset_20260401` is the API identifier for the toolset that includes the agent's file tools. A model name such as `claude-sonnet-4-6` belongs in the agent's `model` setting, while the toolset identifier stays in the `type` field under `tools` with no update required.